Standing at a stalled injection molding machine, a technician can think of several possible faults. She wants to know which to check first and whether anyone has seen this failure before.

The `breakdown-to-next-report` skill in Anthropic's Claude for Manufacturing plugin tells Claude to rank the likely causes. Each candidate comes with three things: the evidence supporting it, the cheapest and fastest test that tells it apart from the others, and the expected fix. Every candidate must also cite the specific prior work orders behind it. The reason is practical: the technician can open those work orders and read what was actually done last time. If a candidate has no citation, the skill treats it as a guess and has Claude label it as one, so she can tell a cause backed by the machine's history from one that is not.